Immediately, within a few minutes, and 10 minutes after issue are the three points at which a user's tokens lapse when an OAuth app's link to a Claude account ends in Sign in with Claude (beta). The refresh token is the one cut off immediately. The access token may keep working briefly and fails within a few minutes. The ID token runs to its expiry, 10 minutes from when it was issued. These timings hold whether the developer or the user unlinks the sign-in connection.